**Adding Claude's computer toolset to a hand-written loop that so far only served the browser toolset. What has to change?**

Your loop now has to reproduce what the SDK's tool runner does for two toolsets. For the beta browser and computer toolsets in Python or TypeScript, that means four things:

1. Compare each call's `toolset_name` with each instance's `toolset_name` (`toolsetName` in TypeScript) to pick the right instance.
2. Produce the answer with that instance's `tool_result` (`toolResult` in TypeScript).
3. Within each turn, record failed calls separately for `browser` and for `computer`, because a failure skips only later calls to the same toolset.
4. When you skip a call, reply with the skipped-call text that belongs to its toolset. The browser and the computer each have their own.